Choosing **Turn off Security Center** disables the Security posture page in claude.ai for the organization. The item lives in the actions menu at the end of the page's header row. Two things follow and persist while the page is off. Every member who can see the page gets no results and reads **Security Center is off**, and calls to the Compliance API's Security posture endpoint return 404 for that organization.